The file `.claude/settings.json` holds project-level hooks for Claude Code. Hooks are commands that run at specific points in Claude Code's lifecycle, such as after a file edit. Since this file can be checked into your repo, the hooks defined in it travel with the project, and your entire team gets the same ones automatically.